**How to Build a Precedent Transactions Set**

Precedent transactions analysis values a company by the prices paid for similar companies in M&A (merger and acquisition) deals, so it reflects control premiums and strategic value. The steps below come from the valuation reference of the initiating-coverage skill, in the equity-research plugin of Anthropic's anthropics/financial-services repository.

1. **Screen for relevant deals.** Look for the same or a similar industry, similar business characteristics, and a size within 0.5x to 2x the target's size. Deals from the last 3-5 years are preferred.
2. **Check each deal's status.** Use transactions that were announced and closed, and avoid withdrawn deals.
3. **Reach a workable count.** The typical universe is a minimum of 5-10 transactions, with the more recent ones weighted higher.
4. **Record the details.** For every deal, note the announcement and close dates, the acquisition price, the structure (cash, stock or mixed), the acquired company's financials at the time, the strategic rationale and synergies, and the control premium paid.
5. **Consult the listed places for data.** They are SEC filings (S-4, 8-K and proxy statements), press releases and investor presentations, and M&A databases such as CapIQ, FactSet and Bloomberg.
6. **Calculate the control premium.** It measures how far the offer exceeds the unaffected price, which is the target's stock price 1-2 days before the announcement.

```
Control Premium = (Offer Price - Unaffected Price) / Unaffected Price
```

The reference gives 20-40% as the typical range for this premium.